Rule 3 of the funding-digest skill (S&P Global plugin, anthropics/financial-services) makes `get_rounds_of_funding_from_identifiers`, the detailed rounds tool, the primary data source instead of `get_funding_summary_from_identifiers`. The skill describes the summary tool as faster but less reliable: it can return errors or incomplete data even when detailed rounds exist. The summary tool is acceptable only for quick aggregate checks, namely total raised and round count, and results that seem low should be verified against the rounds tool.